**Q: My understanding is that Genius Council builds in a dissenting voice, so the members don't simply agree with each other. Is that correct?**

Yes, going by the plugin's listing in the Claude marketplace. Genius Council, from Lex at SigmaStudioz, puts a real decision to a council of ten named problem-solving habits, and the listing states that "one member argues the other side." It also says how conflicts between members are reported: "the disagreements come with what would settle them." A disagreement therefore arrives in two parts, the point on which the members differ and the thing that would resolve it.